Running Claude Code on Google Cloud's Agent Platform with a model that predates Claude Opus 4.5, Claude Sonnet 4.5, and Claude Haiku 4.5 puts you in a configuration without tool search. Turning the feature off yourself has the same result:

```
ENABLE_TOOL_SEARCH=false
```

In both cases, and in other setups that lack tool search, a request that needs tools from a Model Context Protocol (MCP) server still connecting in the background doesn't wait inside `ToolSearch`. Claude calls `WaitForMcpServers` for that purpose.